**If a provider reroutes a few eval calls to another model under load, can't I just log a warning and keep the scores?**

A warning isn't enough, because a silently substituted model, whether from a provider fallback or a capacity reroute, invalidates the comparison. A runner built with `/claude-api build-eval` should record `model` on each row from the response, not from its config, and assert on it. When the response's `model` differs from the requested one, fail the attempt loudly and log it in `errors.jsonl`. The one acceptable difference is documented alias-to-snapshot resolution.

That assertion has a gap: silent fallback may not appear in response fields at all. Where your provider exposes usage or billing records, cross-check the run's aggregate against them too.